A Go service at an engineering firm asks Claude Opus 5.6 to analyze bridge-inspection notes at a very high reasoning setting. The visible reports are only a page long, so the developer sized the output limit for a page and left no slack.

On Claude Opus 5.6, thinking counts toward that limit even when its content isn't returned. The field is `max_tokens` in the Messages API, spelled `MaxTokens` in Go and C# and `maxTokens` in Java and PHP. It has to leave room for thinking on top of the report.

The right size depends on the work. For agentic coding, set it to 128,000 tokens, the model's maximum. For other work at `xhigh` or `max`, the top two levels of the effort parameter (`output_config.effort`), start at 64,000, which fits this analysis job. With limits this large, stream the response.